**Briefing: the Blender plugin in the Claude marketplace**

Blender is one of the plugins listed in the Claude marketplace on claude.com, at claude.com/marketplace/plugins/blender. Its one-line description reads "Natural language interface with the Python API and documentation," and the listing carries an "Add to Claude" link that opens in a new tab.

*What the listing says it does.* The longer description calls the product Blender MCP. According to the listing, Blender MCP "offers a natural language interface with Blender's Python API." The Python API in question is Blender's own, and a natural language interface is one that a person addresses in ordinary words. The listing credits this interface with two results. The first is improved access to documentation. The second is that users can explore and understand complex setups.

*What it depends on.* The server side of Blender MCP, which the listing calls the MCP Server, comes with a prerequisite: an add-on is required in order to use it. For that add-on, the marketplace page sends users to a set of instructions hosted at https://lab.blender.org/mcp-server/#addon and asks them to follow what is written there.

*Two addresses.* The plugin's description and the "Add to Claude" link are on claude.com, while the add-on instructions are on lab.blender.org.